**Judging the whole conversation**

Dana, a quality analyst, wants to know how to tell whether a support agent really helped someone. She cares about the actions it took and the words it sent back, and she wants a worked sample to study.

The support-desk example in Anthropic's single-agent-loop-kit repository offers one in `evals/golden.jsonl`. An eval is a set of tasks used to score a system, and this file holds nineteen of them. They are end-to-end tasks, and grading looks at two things: what the agent did and what it told the customer. Every task also states which customer is signed in, using a field named `customer`. The tasks concern Tamberwick Home, a made-up company. Dana can open the file to see nineteen cases scored on both action and reply, each tied to a named signed-in customer.